# Timing rules for Message Batches: 1 hour typical, 24 hours maximum

The Message Batches API on Claude Platform processes each batch of Messages requests as fast as possible, and most batches are complete within 1 hour. Results open up at the earlier of two moments: when all messages in the batch have completed, or when 24 hours have passed. A batch whose processing is not complete within 24 hours expires.